**Is there a rule for how to construct the beta Managed Agents classes in Java SDK v3, or do I check each one?**

Count the required fields that remain once the one-value `type` is gone in v3 (Claude API version 2026-10-21). A class with exactly one left gains an `of` factory that takes that field, and its builder works without the `.type(...)` call. A class with none left loses `of(type)`, so you use an empty builder.

```java
// One required field left
BetaManagedAgentsTextBlock.of("Hello Claude!");

BetaManagedAgentsTextBlock.builder()
    .text("Hello Claude!")
    .build();

// No required field left
BetaManagedAgentsAlwaysAllowPolicy.builder().build();
```

In both cases the builder supplies `type` itself, and the JSON sent to the API is unchanged.